Encoded bytes, a web address or a file ID: a Java program may hold any one of these when it wants the Claude API to read a document. A base64-encoded PDF is wrapped in `Base64PdfSource`, and a PDF address is wrapped in `UrlPdfSource`; both go to `.source(...)`. An ID from the Files API has a separate call, `.fileSource(id)`. All three are set on the builder of the Claude Java SDK's `DocumentBlockParam`.

```java
DocumentBlockParam.builder()
    .source(UrlPdfSource.builder().url("https://...").build())
    // or .source(Base64PdfSource.builder().data(base64String).build())
    // or .fileSource(id)
    .build();
```